In Claude Tag and new projects experience transcripts from the Compliance API for Claude Enterprise, the first `user` message often begins with session instructions and context, such as project instructions and memory, and sometimes contains nothing else. That material sits in a `text` block within `<session-context nonce="...">`, whose closing tag carries the `nonce` attribute again. Guidance on handling a message, or word of what changed in the session, is wrapped in a different Anthropic-added tag, `<system-note>`.